**Call failures and mid-stream failures in Rust**

Timing determines which error type a Rust program sees from the Claude API. Once a stream is under way, an error event, a client timeout, or a connection failure appears as `StreamError::Event`, `StreamError::Timeout`, or `StreamError::Connection`. When the call itself fails, an error response, a client timeout, or a connection failure appears as `CallError::Api`, `CallError::Timeout`, or `CallError::Connection`. The Anthropic Rust SDK places the two types at the `anthropic` crate's root.

```rust
// err is a StreamError
match err {
    StreamError::Event(error) => { /* error event in the stream */ }
    StreamError::Timeout(error) => { /* timed out mid-stream */ }
    StreamError::Connection(error) => { /* connection failed mid-stream */ }
    _ => {}
}
```